**Q: Our gateway only accepts a short list of models. We want Auto mode to work in Claude Desktop on 3P, so is there anything extra to let through?**

Yes. Auto mode, where Claude decides which actions need approval, relies on a safety check of risky actions. Until Anthropic ends Claude Code's built-in safety check, that check steps in for Claude Desktop on 3P (third-party), and your gateway must accept the check's model. By default that model is `claude-sonnet-5`, so allow it on the gateway.

If you pick another model for the built-in check with the `autoModeClassifierModel` key, the gateway has to accept that one. When the provider refuses the model set there, the check blocks every action it reviews.